For a weather-alert service, the quickest setup seemed to be one check: accept any identity token that is addressed to the alert writer. The developer entered only the intended recipient, and Anthropic would not accept the rule.

The rule belongs to Workload Identity Federation, which exchanges a JWT from an identity provider for a short-lived Claude API token. Anthropic rejects a federation rule whose `match` block holds only `audience`, and it also rejects a block with no matchers at all. The restriction guards against rules that would accept every token from an issuer. At least one of `subject_prefix`, `claims` or `condition` has to be set, and `audience` can sit alongside it:

```json
"match": {
  "audience": "alert-writer",
  "subject_prefix": "job:storm-alerts"
}
```

With this block, a JWT must carry that audience and also have exactly that `sub`.